**Q: I keep my config in a `dotfiles` folder and link everything into my Windows profile. How does srt's profile read grant cope with that?**

The profile read grant in the Anthropic Sandbox Runtime's Windows alpha, which lets sandboxed commands read listed profile directories, does not follow links. Junctions, symbolic links and cloud-only (placeholder) directories are skipped and reported, and nothing is written through one.

One case differs: a listed directory that is itself a link into the profile, such as `.cargo` pointing at `dotfiles\.cargo`. The grant covers the target in its place, and exclusions beneath it keep their denies. A linked `.gitconfig` or `.cargo\config.toml` gets no such treatment, so its target stays unreadable until you add it:

```
srt-win profile grant --include <path>
```